About 500KB is the size given for re-downloading the moremas/build-with-claude repo during onboarding of a Code-with-Claude Makers Cardputer. The figure comes with the claim "no update mechanism needed", since a later run of the onboarding command simply downloads the repo again. Both the number and the claim are stated in `/maker-setup`, the slash command defined in `commands/maker-setup.md` of the cwc-makers plugin in anthropics/claude-plugins-official.